**Bloomberg Law in the Claude Marketplace**

Bloomberg Law is a plugin in the Claude marketplace, where it appears under the tagline "Legal intelligence powered by Bloomberg AI." The plugin connects Claude to Bloomberg Law MCP, and that connection gives Claude access to court dockets. A docket is a court's running record of a case and of the filings made in it.

The collection covers two levels of the court system, federal and state. The marketplace listing calls this collection "market-leading," which is the listing's own characterization.

Search is the first capability that the listing describes. Users of the Bloomberg Law plugin can search dockets across six dimensions:

1. cases
2. parties
3. courts
4. judges
5. filings
6. keywords

A lawyer may therefore begin from whichever detail is already known, such as the name of a litigant, the judge, the court, or a term of interest.

The intended audience is also stated. According to the listing, the plugin is built for legal teams with three needs: reliable docket research, case monitoring, and workflow integration powered by Bloomberg Law. The first of those needs corresponds most closely to the search capability, since docket research starts with locating the relevant federal or state matter. Two Bloomberg names appear in the listing in different roles: Bloomberg AI is credited in the tagline, and Bloomberg Law MCP is what Claude connects to.